Kenji starts large multi-agent jobs in Claude Code before leaving his desk. Once, he ran out of usage partway through, several agents were dropped, and he had to work out what to rerun. Since then he has split jobs into small pieces by hand.

For dynamic workflows, that precaution against dropped agents became unnecessary in Claude Code 2.1.271, released on September 14, 2026. The release improved dynamic workflows so that they pause when the user hits their usage limit and continue automatically when the limit resets. Previously, the affected agents were dropped.

The usage limit itself still applies, so Kenji's job waits until the reset before it makes further progress. He can confirm that his installed version is 2.1.271 or later with:

```
claude --version
```